Midway through a session in a recipe-planning app, the user reveals a nut allergy, and the app adds a system-role instruction about it. The developer wants to be sure the instruction keeps applying for the rest of the chat, unlike a brief hint that should vanish.

In the Messages API, the `clear_at` field on a `role: "system"` message controls this. It accepts exactly two values, `"never"` and `"next_user_message"`. The default is `"never"`: the message renders, meaning the model receives its text, at its position on each request that includes it. The allergy instruction therefore needs no `clear_at` at all.

```json
{ "role": "system", "content": "The user has a nut allergy." }
```

The other value limits a message to the current turn. Turn-scoped messages are a beta feature requiring the `mid-conversation-system-clear-at-2026-08-21` header, on models supporting mid-conversation system messages.